A protocol writer with a nursing background has finished the clinical parts of a trial plan and now faces the statistics. He wants to know how much detail to expect and what the default conventions are.

With the clinical-trial-protocol skill from Anthropic's anthropics/healthcare repository, Step 4 (`04-protocol-operations.md`) tells Claude to generate protocol Section 9.4, Statistical Analyses, at about 400 lines. The instruction is marked critical: all subsections from 9.4.1 to 9.4.9 must be generated with detailed methods.

Subsection 9.4.1, General Approach, sets the conventions. Categorical variables are summarized as n (%). Continuous variables are summarized as mean ± SD, median, range/IQR, min and max. Alpha, the significance level, is 0.05 and two-sided unless specified, and treatment effects come with 95% confidence intervals. The skill's README warns that generated protocols do not substitute for professional biostatistician review.